The founder of an interactive horror game is estimating costs. Claude Fable 5.2 narrates, and sometimes it starts a scene, gets declined partway through, and a second model takes over. She asks whether she pays once or twice. The handover comes from refusal fallbacks, the beta Claude API feature enabled with the `fallbacks` parameter and the `anthropic-beta: server-side-fallback-2026-07-01` header, which re-runs a declined request on a fallback model within the same call. For a mid-stream decline, both parts are charged. The declined attempt is billed at normal rates, and the rescue is billed at the fallback model's own rates. With `"model": "claude-fable-5-2"` and `"fallbacks": [{"model": "claude-opus-4-8"}]`, her estimate for such a turn adds the interrupted Claude Fable 5.2 attempt to a rescue priced at Claude Opus 4.8 rates.